**My key is scoped to the whole organization, so I expected each Claude API call to see everything in every workspace. Is that wrong?**

Yes. Every Claude API request runs in exactly one workspace and can only access resources in that workspace. The exception is organization-level requests, such as Admin API requests. The key's type and scope determine which workspace a request runs in. A key scoped to a workspace stays within it, and with an organization-scoped key you send a workspace ID header on each request to choose one.

These key types don't apply on Claude Platform on AWS or Claude Models on Google Cloud (Anthropic managed), where the request names the workspace itself. On AWS it goes in the `anthropic-workspace-id` header, and on Google Cloud it goes in the base URL.